After a laptop crash, the developer of a tabletop dungeon-master tool tries to rebuild a campaign. Over the evening the tool had given Claude Opus 5.5 several new directions, such as "the party is now underwater". He hopes the platform kept a list of them that he can fetch.

Those directions were mid-conversation system messages, meaning `{"role": "system"}` entries appended to `messages` on the Messages API. The feature is a request-shape capability: it changes what a request may contain, and the messages flow through the standard inference path. Nothing is stored server-side after the response, so no such list exists.

The fix is on his side. The tool should save the full `messages` array, system entries included, and send it again on later `/v1/messages` requests. The feature is eligible for zero data retention, with restrictions that apply to Covered Models.